Before locking down Claude Code, a platform engineer named Tomás wants to know what will survive. His company has handlers in its centrally deployed configuration, an internal app built on the Agent SDK, and one plugin that everyone is required to have.

All three keep working. When the managed setting `allowManagedHooksOnly` is `true`, Claude Code runs hooks from exactly these origins:

- hooks defined in managed settings, the configuration the organization deploys
- hooks that the Agent SDK registers in process
- hooks from plugins that managed settings force-enable through `enabledPlugins`

```json
{
  "allowManagedHooksOnly": true
}
```

Tomás checks that the required plugin is force-enabled in managed `enabledPlugins`, because a plugin that a developer merely installed is outside the list. One exception applies in terminal sessions: a force-enabled plugin with a `command` source is disabled unless `disableCommandPluginSources` is explicitly `false`.